**Q: Is it OK to hit the retrieve endpoint repeatedly to find out when my Claude Message Batch is done? I believe it's safe to poll. Also, where do the results come from?**

Your belief holds. In the Claude Message Batches API, the retrieve endpoint is idempotent and can be used to poll for completion:

```
GET /v1/messages/batches/{message_batch_id}
```

To access the results, make a request to the `results_url` field in the response. The API also defines a results endpoint, which streams the results of a Message Batch as a `.jsonl` file:

```
GET /v1/messages/batches/{message_batch_id}/results
```